Twelve columns of test scores sit in Mei's workbook, and she cannot decide which belong in front of the funders of her math tutoring program. Her habit is to chart everything and let readers work it out.

When Claude writes an impact report from uploaded program data, the Outcomes & Impact section handles this choice. It is the data-driven part of the report that shows participant results. Claude identifies the strongest metrics and presents them visually in tables and charts, including before/after comparisons, year-over-year growth and achievement against goals.

Mei uploads her pre/post test scores with her other program records and asks for visualizations that show academic growth, attendance trends and program reach. Before the report goes to funders, she cross-checks the critical figures in those charts against her source records.